**Branching on missing text when parsing a flagged message**

A parser for Safety Cases API responses shouldn't assume that a flagged message arrives with its text. If Anthropic can't supply the text, `details.content` is `null`, and `details.model` may be too. In this Python example, `body` is the parsed JSON response:

```python
details = body["details"]
if details["content"] is None:
    reason = details["content_unavailable_reason"]["type"]
    if reason == "not_captured":
        print("No copy was stored")
    elif reason == "stored_copy_unavailable":
        print("Anthropic can't return the stored copy")
```

The field that separates the two cases is `details.content_unavailable_reason.type`.